Naming 1–2 grandparents in a chat is enough to begin family history research for free, with no external accounts required, in one Claude marketplace plugin. Someone who already has a GEDCOM file can bring that instead, and a FamilySearch tree is another optional starting point. These entry routes are described in the marketplace listing for AncestralFire.